**Walkthrough: attaching a Claude user profile to a customer signup**

On 15 March 2026, an individual in Spain signs up for the pro plan of an app built on the Claude API. The app's own system calls this person `user-4821`. Since their requests will reach Anthropic under the app's organization, the app creates a Claude Platform user profile so that Anthropic can distinguish them from the app's own requests and from other customers'.

**Step 1: create the profile, once.** The app sends `POST /v1/user_profiles` with the details it chose to share:

```json
{
  "external_user_details": {
    "entity_type": "individual",
    "country": "ES",
    "reference_id": "user-4821",
    "onboarded_at": "2026-03-15T10:00:00Z",
    "account_status": "active",
    "email_hash": "8fac453d04351152e705c17d1ce2a0f079400e2a0edf662e97d803427fd608c9"
  },
  "metadata": {
    "plan": "pro"
  }
}
```

Each of these fields could have been left out. The body sets no `access_type`, so the request makes an `application` user profile, the type for end customers who use your product.

**Step 2: keep the returned ID.** The response contains the profile and its `uprof_` ID. That ID is opaque: it holds neither the country, the reference ID, the plan, nor any other submitted detail.

**Step 3: attribute requests.** Every request the app makes for this customer carries the ID.

Afterward the profile contains the submitted details and any program status or enforcement status that Anthropic sets. The customer's conversations with Claude are not included in it.